**We have no sensor feed and nothing connected. Am I right that the breakdown chain in Claude for Manufacturing still runs?**

Yes. The breakdown-to-next-report skill requires no connector, and it runs with no sensor data at all. When more is available, it uses it. If a CMMS (maintenance management system) connector is connected, the skill reads assets, maintenance history and PM (preventive maintenance) plans from it; Limble is the worked example. It also reads an export from the plant's historian, the system that holds sensor readings, and any photos that have been uploaded.